**Prerequisites for adding a certificate authority to an MCP tunnel**

A certificate authority (CA) is added to a Claude Enterprise MCP tunnel with three things in hand:

- OpenSSL 3.
- An Owner.
- A `ca.crt` file from a CA that is dedicated to the tunnel and meets the CA certificate requirements.

Timing matters as much as the inputs. The CA goes on the tunnel before any server certificate from it is deployed, since requests fail unless that CA is active there.